**I put an `autoMode` block in my repo's `.claude/settings.json` and nothing changed. What should it look like?**

The location is the problem. The classifier model behind Claude Code's auto mode ignores `autoMode` in project settings, so move the block to `~/.claude/settings.json`:

```json
{
  "autoMode": {
    "environment": [
      "$defaults",
      "Source control: github.com/example-org and every repo under it",
      "Trusted internal domains: *.internal.example.com"
    ],
    "allow": [
      "$defaults",
      "Deploying to the staging namespace is fine, it's isolated from production and resets nightly"
    ]
  }
}
```

Here `environment` describes trusted infrastructure and `allow` names a routine action, both in plain English. Leave `"$defaults"` in every list you define. If it's missing, your entries can replace that list's built-in rules when you meant to extend them.